**`run_now.py` and report indexing lag**

`run_now.py`, the manual-run script in the Sentry triage quickstart (`anthropics/claude-quickstarts`), retries an empty file list a few times before giving up. The quickstart's Claude Managed Agents agent writes its report to `/mnt/session/outputs/`, a directory that the Files API captures automatically. Indexing can lag 1-3 seconds after the session goes idle, which is why the retries exist. If the script still finds no files, the streamed transcript shows whether the agent actually wrote the file.